To see what Claude Academy publishes for a product, a user can ask Claude something like "List every Academy tutorial for Claude Cowork." The listing can cover the whole site or be filtered by kind or product. Each course shows how many lessons it has, and items with video say how many. Lessons themselves show up only with `kind=lesson` or by way of their course. The Claude Academy connector handles these requests with its `list_content` tool.